Teams that manage a Claude Enterprise MCP tunnel stack through Argo CD use the Helm removal instructions except where Argo CD has its own. Stopping the stack differs in three places. Automated sync is switched off before anything else. The `kubectl -n mcp-tunnel scale deployment/mcp-tunnel --replicas=0` command and the `kubectl wait` for gateway pod deletion still run, but the trailing `&&` and `helm uninstall` are dropped. Finally, when no pods remain, the thing to delete is this install's Application.